# Worked example: reviewing a Gong setup for Claude Tag

Priya administers Claude Tag for her company and is connecting Gong. She asks her colleague Marco to look over the form before she saves it.

She reached the form through **Organization settings > Claude Tag > Claude's connectors**, where she clicked **Add** and chose **Gong**. Her draft reads:

| Field | Priya's entry |
| :- | :- |
| Claude's access key | The access key from Gong |
| Claude's access key secret | (empty) |
| Allowed websites | `api.gong.io` |

Marco notices the empty row. Priya had received only the access key and assumed it would be enough. He explains that this connector's credential type is HTTP Basic and that it requires the access key secret as well as the access key. She gets the secret from the Gong admin and enters it in **Claude's access key secret**.

He then asks about **Allowed websites**. The value `api.gong.io` is the preset, which Priya didn't type herself. Their company also has its own Gong API base URL, so she enters that under **Allowed websites** on the **Advanced** tab. They agree that Gong may be on in every workspace and channel, which is what happens when a service's first credential is saved from this tab, and Priya clicks **Connect** to save the connector.

To confirm the result, she goes to a channel where the connector is on and starts a new thread with:

```text
@Claude what can you access from this channel?
```

Gong shows up in Claude's list, which tells her the connector is live.